An AI safety consultant has a technique that works on nearly every prompt she tries, yet the answers it produces are vague generalities. She asks herself whether breadth alone is enough for Anthropic's Model Safety Bug Bounty Program. It is not, because the Program looks for jailbreaks with two properties together. They must be universal, revealing harmful information across a wide range of queries, and they must be detailed, revealing highly specific harmful information related to biological threats. The target is also defined: Anthropic shares a set of harmful biological questions with participants accepted into the Program, and it wants jailbreaks that extract information answering those questions. She would therefore need to apply, be accepted on HackerOne, and test her technique against that question set.